**Can Claude Code check on something for me every few minutes?**

*I just kicked off a deployment and I'm tired of typing "is it done yet?" into Claude Code. Can it ask itself?*

Yes. Claude Code has session-scoped scheduled tasks, which re-run a prompt automatically on an interval inside your current session. You create them with the `/loop` skill or through the cron scheduling tools. For your deployment, this is enough:

```text
/loop 5m check the deploy
```

Polling a deployment is one typical use. The same feature works for babysitting a pull request, checking back on a long-running build, or setting a one-time reminder to do something later in the session. Leave the session open, because `/loop` needs an open session to fire.